**`claude.ai` and Claude for Government are separate hosts**

`claude.ai` is the host that personal Claude accounts use, and it is separate from the Claude for Government service. The accounts do not cross over in either direction. A personal account cannot sign in to Claude for Government, and a Claude for Government account cannot sign in to `claude.ai`. Agencies reach Claude for Government at the domains provided during onboarding, and at their own custom domain if they have one.